**I just want starter code for a responsive page and don't want to install anything. Which Claude product fits?**

Claude.ai is the one that Anthropic's October 10, 2025 article "Build responsive web layouts" describes for this case. The article presents it as a browser-based interface, accessible from any browser with no installation required. A developer pastes layout requirements and receives complete responsive HTML/CSS with proper viewport configuration and media queries. Anthropic calls it good for learning responsive patterns and generating boilerplate. The article's other option, the command-line tool Claude Code, requires npm installation and API access and is built for refactoring responsive layouts in large codebases.